**Q: I'm writing a type for the response I get after uploading a Skill to the Claude API. What fields come back?**

The Claude API's `POST /v1/skills` returns a Skill object with seven fields. `type` is always `"skill"`. `id` is the unique identifier. `created_at` and `updated_at` are ISO 8601 date-time strings for creation and last update. `display_name` is the human-readable label, `latest_version_id` is the ID of the newest Skill Version, and `source` is an object saying where the Skill comes from. An example response:

```json
{
  "id": "skill_01JAbcdefghijklmnopqrstuvw",
  "created_at": "2024-10-30T23:58:27.427722Z",
  "display_name": "display_name",
  "latest_version_id": "latest_version_id",
  "source": {
    "type": "custom"
  },
  "type": "skill",
  "updated_at": "2024-10-30T23:58:27.427722Z"
}
```